**Questions and answers on state and handlers in the Chat SDK × Claude Managed Agents quickstart**

These answers concern `managed-agents/chat-sdk` in anthropics/claude-quickstarts, a browser research analyst built on Vercel's Chat SDK and Managed Agents sessions.

*Should the message handler await the turn?* On the web adapter it should, and the project's `skill.md` explains why fire-and-forget breaks there. Slack, Teams, Discord, Telegram and WhatsApp reverse the rule. As webhook surfaces they need an ack in seconds and a post later, so their turns are dispatched fire-and-forget.

*Does a port to those platforms still avoid a mapping?* It does not. The web version uses the conversation ID as the session ID, whereas a webhook handler must create a session for each new platform thread and keep the mapping.

*What guards IDs and routes?* Browser-supplied conversation IDs go through the `ownedSession` check, and `getUser` is the single auth boundary for all four API routes. The card is never stored and is validated strictly on the client.

*Which streaming issues does `skill.md` cover?* It treats preview reconciliation, the streaming org gate, and proxies reaping the held response.

*Can the analyst remember anything between sessions?* A suggested extension adds a memory store for the user's interests and past briefs, set with `resources: [{type: "memory_store", ...}]` on `sessions.create`.

*Can it examine a codebase?* Another suggested extension mounts a GitHub repository with `resources: [{type: "github_repository", ...}]`, which lets it research an open-source repo from the inside.